Devon's team merged its sign-off rules a week ago, and the Claude settings all look right, yet pull requests get neither a status nor a comment about approvers. A colleague recalls that the company's GitHub enterprise accepts connections only from certain network addresses.

That restriction can explain the silence. Claude Approvals, the pull request check that reports who still has to approve, sends requests to GitHub, and GitHub refuses them when they come from an address that isn't on an organization's IP allow list. The result can be no check and no comment.

Devon should ask an owner of the repository's GitHub organization or enterprise whether it restricts access by IP address. If it does, the owner needs to allow all of Anthropic's outbound addresses. Once the addresses are allowed, Devon pushes a commit to his pull request.